**Private ranges by default, your list once you set one**

Out of the box, the proxy in a Claude Enterprise MCP tunnel allows addresses in the RFC 1918 private ranges. A server at some other address needs a range added for it, and that range should be the tightest one that contains the address. Writing the list overrides the default, so a list with only the new range leaves out servers on private addresses; enter their ranges too. The proxy setting that holds the list is `upstream.allowed_ips`.